A Java app that narrates city walking tours streams Claude's descriptions. Its metrics should count every error that the Claude API reports, and separately count those that interrupt narration already underway. The Java SDK has a class for each need, both in `com.anthropic.errors`. `SseException` catches only error events, the errors that arrive inside a stream. `AnthropicServiceException` catches every error response and every error event. Put the narrower class first:

```java
} catch (SseException e) {
    // error event in a stream
} catch (AnthropicServiceException e) {
    // error responses
}
```

With the first block removed, `AnthropicServiceException` handles both kinds. Connection failures, client timeouts, and mid-stream connection drops are a separate case, caught with `AnthropicIoException`.